**Q: I assumed I need the Data plugin before Claude Cowork can handle analytics questions, but our admin hasn't made it available. Am I stuck?**

You aren't stuck, because the plugin is optional for ad-hoc data questions. If your admin manages plugins and Data isn't available yet, skip it and give Cowork a plain prompt that states the business question and asks for the SQL, the run and the explanation. That prompt works without the plugin.

The Data plugin gives you a head start. It bundles warehouse-and-BI skills for SQL generation, table profiling, dashboard specs and metric narratives, and these are already structured to read a data model and write queries against it. Two of its skills are `/write-query` and `/explore-data`.